**`provider_config`: the field that changes with the cloud**

`provider_config` carries the cloud-specific settings in `POST /v1/organizations/external_storage`, the Admin API call that registers a customer's bucket for Enterprise Frontier Safeguards (EFS) on Claude Platform. Amazon S3 uses an `aws` configuration like the one below. For Google Cloud Storage, swap in the `gcp` configuration from the Cloud Storage registration step and leave the rest of the request alone. Java and PHP spell the field `providerConfig`, while C# and Go spell it `ProviderConfig`.

```json
{
  "type": "aws",
  "account_id": "444455556666",
  "bucket_name": "exampleco-claude-retention",
  "region": "us-east-1"
}
```